A tabletop role-playing bot runs campaigns that last months on Claude Fable 5.1. Its developer shrinks old history with his own call, "Summarize the above," and players complain that house rules vanish. A friend building a similar bot never wrote a summary prompt at all.

Replacing a long conversation with a summary is called compaction, and the question is who performs it. Claude Fable 5.1 responds well to explicit direction about what the summary has to retain. Server-side compaction on Claude Platform already supplies that direction, so the friend, who relies on it, needs no custom wording. Code that compacts on the client side has to provide the instruction itself. The developer can replace his one-liner with a summarization prompt that names what must survive, such as decisions, constraints, open items and exact details, or he can let server-side compaction do the trimming.